Players of a text adventure game complain that the narrator's replies arrive too slowly. The studio runs Claude Opus 5.5 on Claude Models on Google Cloud (Anthropic managed), the platform operated by Anthropic, and the developer has been trimming prompts to gain speed.

Fast mode is available for Claude Opus 5.5 on this platform. It is turned on with one field in a plain Messages request:

```json
"speed": "fast"
```

The request goes without the `fast-mode-2026-02-01` beta flag.

Claude Fable 5.2 and Claude Mythos 5.2 also have fast mode on this platform in Messages API requests. Managed Agents is narrower: on Claude Models on Google Cloud (Anthropic managed), Claude Opus 5.5 is the only model with fast mode there. If the studio later rebuilds its narrator on Managed Agents and still wants fast mode, it has to stay on Claude Opus 5.5.